`linkedin-educational-howto-post` drafts a practical educational post for LinkedIn. The skill belongs to LinkedIn Posts Skills - Automations.app, a plugin on the Claude marketplace. Its listing says the post teaches one professional task, and that it does so with accurate steps and a reproducible example.